Adaeze leads a mobile team and is setting up Claude Code for a new repository. She has some configuration that belongs to this project and some personal defaults that she wants regardless of the project, and she isn't sure which folder holds which.

Claude Code reads project-scoped configuration from the `.claude` directory. That covers five kinds of things: settings, hooks, skills, subagents, and rules. A project keeps its `.claude/` directory at its root, so the configuration for the mobile app goes there.

Her user-level defaults have a separate home at `~/.claude/`. The split is therefore simple: a hook or subagent meant for this one repository goes under `.claude/` at the repository root, and Adaeze's own defaults go under `~/.claude/`.